**How to complete sections 8.3.8 and 8.3.9 of the clinical-trial-protocol template**

These steps cover Events of Special Interest (8.3.8) and Reporting of Pregnancy (8.3.9) in `FDA-Clinical-Protocol-Template.md`, an asset of the clinical-trial-protocol skill in Anthropic's anthropics/healthcare repository.

1. **Decide whether each one applies.** Include content if it is applicable, and otherwise keep the heading and note it as not applicable.
2. **In 8.3.8, describe other events that merit reporting.** The recipients are the sponsor, study leadership, the Institutional Review Board (IRB) and regulatory agencies. As an example, the template notes that oncology trials often capture secondary malignancies.
3. **Add reportable events that earlier parts of the protocol left out.** The template names cardiovascular and death events, medical device incidents (including malfunctions), laboratory test abnormalities, and overdose of the study intervention, meaning the drug, biologic or device under study.
4. **Treat pregnancy as its own category in 8.3.9.** The template holds that pregnancy is not an adverse event, although some studies need unique considerations should one occur during the study.
5. **State the pregnancy-related policy and procedure.** Include appropriate mechanisms for reporting to the Data Coordinating Center (DCC) or the National Institutes of Health (NIH), the Investigational New Drug (IND) or Investigational Device Exemption (IDE) sponsor, study leadership, the IRB and regulatory agencies.
6. **Provide appropriate modifications to study procedures.** The template's examples are discontinuing the study intervention while continuing safety follow-up, and requesting permission to follow pregnant women to pregnancy outcome.
7. **Delete the italic instructions.** Your own text goes where `<Insert text>` appears.